Sketching the flow for a kitesurfing school's lesson bot, a developer draws one arrow out to Claude and one arrow back, with the wind lookup happening somewhere in the middle. The drawing is missing a round trip. On the Claude Messages API, which takes a conversation and returns Claude's next message, an answer that involves a tool call takes two requests.

Request one defines the tool and asks the question. Its response contains Claude's call to the tool, in a `tool_use` block, and stops there. The bot's own code then runs the lookup and builds request two from that first response: it repeats everything already sent, adds the response's `content`, and adds the tool's result. The response to request two holds the answer that the student reads. The corrected drawing has two arrows out, two back, and the lookup between them.